**Our HR business partners use different survey tools, and their readouts all look different. Do we have to move everyone onto one platform before Claude Cowork can help?**

No. Share your customized `/org-planning` skill instead. Once you've edited this Human Resources plugin skill in Claude Cowork, it carries your anonymization rules, your segment thresholds, and your action-plan format. Sharing it with teammates means HRBPs (HR business partners) across the organization produce the same shape of brief. Leaders then see consistent readouts whether a given survey ran in Lattice, CultureAmp, or a Google Form, because the standards travel with the skill.